"Suggest patches" is one of the jobs in the `/claude-security` menu of the Claude Security plugin for Claude Code. It turns a report's findings into patch files that the user applies when they choose. The findings come either from an existing report the user picks or from a fresh scan that the job runs first. The report must still describe the current code. The plugin will not draft a fix against code the scan never saw, and when a report has gone stale it says so instead of patching from it.